**Q: Our production people want a straight port and our developers want a redesign. Can we just start and sort it out later?**

Anthropic's forward deployed engineers warn about what follows. In "How to prepare for AI-driven code modernization projects," they report that people closest to production want a transform, with the stack swapped and behavior held constant to contain risk. Engineers who have lived with the codebase and want to pay down tech debt, along with business stakeholders naming new requirements, often want a reimagine, a rebuild with modified behavior. The authors call both positions reasonable. Left unresolved, however, the question resurfaces later as an argument over whether a given change is "correct." Building consensus on the path adds initial friction, they say, but streamlines the project as a whole.